**`claude update` on Claude for Government devices**

`claude update` is the terminal command that updates Claude Code on a standard installer setup:

```bash
claude update
```

It matters on devices connected to Claude for Government (early access) because the managed settings placed there turn off background updates. Users who installed Claude Code with a package manager update through that package manager. Administrators can also distribute new versions with their own software deployment tooling. The Claude for Government setup requires Claude Code 2.1.336 or later, which `claude --version` confirms.